The English language arts (ELA) reference of Anthropic's `k12-lesson-differentiation` skill has Claude detect which of four scenarios describes the lesson to be adapted. In Scenario A, the lesson already exists in the prior conversation. In Scenario B, the teacher uploads it. In Scenario B2, the teacher links it by URL. In Scenario C, no source lesson is present. For Scenario A the instruction is to use the lesson produced or discussed earlier directly: "Do NOT re-ask the teacher to share it."